An administrator at a shipping firm wrote a friendly explanation for staff whose Claude requests get blocked, yet users send him screenshots of errors with nothing added at the end. He needs to know whether the extra text is switched on at all.

He can check the Compliance API activity feed, `GET /v1/compliance/activities`. When the configuration of Inference hooks (the feature that sends prompts to the organization's endpoint for a verdict) is created or updated, the feed records `inference_hooks_config_updated`. Its `deny_message_enabled` field says whether the appended deny message is turned on after that change.

When it is on, the error for a blocked request ends with the administrator-written message, or with the built-in default if none is configured. Two cases append nothing: the setting is off, or the administrator-written message, held in `deny_message`, is empty. He should inspect both fields.